Chapter 9 of Anthropic's Prompt Engineering Interactive Tutorial is titled Building Complex Prompts (Industry Use Cases) and is the last numbered chapter of this unmaintained course on prompting Claude. It covers Complex Prompts from Scratch - Chatbot and Complex Prompts for Legal Services. Two exercises follow, Complex Prompts for Financial Services and Complex Prompts for Coding, and the chapter ends with Congratulations & Next Steps.